**Q: Why does Claude Code's Grep tool sometimes give only file names? And does "No entries at this offset" mean nothing matched?**

File names alone are the default. Grep has three output modes:

- `files_with_matches`, the default, returns paths with no line content.
- `content` returns the matching lines with file and line number.
- `count` returns the number of matching lines per file, then a total across all matching files. With a `multiline` pattern that can match a line break, it counts matches instead.

`No entries at this offset` doesn't mean the search came up empty. It appears in `content` mode when the pattern has matches but the `offset` parameter points past the last one. Claude then widens or resets the offset.